# A Session Timeline for the agents-md Mod

This sequence follows Claude Code's built-in agents-md plugin through one load in a mode that reads `AGENTS.md` files (`claude-md-or-agents-md` or `claude-md-and-agents-md`). It touches all four engine events that the plugin hooks and all three of its telemetry events.

1. **`session.start`.** The session opens, and the plugin sends `agents_md_mode`, once per fresh load, carrying `mode` and `is_interactive`.

2. **`prompt.context`.** The engine hands over its instruction files. Each `AGENTS.md` the plugin adds takes the position of a project file of its directory. The root comes first, a file goes before the first deeper project file or else after the last project file, and all of them precede memory. If a hook higher up rewrote the `claudeMd` text, the files handed over are unknown and nothing is added. The first context of the load sends `agents_md_load`.

3. **`tool.call` on `Read`.** Reading a file in a subdirectory can attach nested `AGENTS.md` files from the directories between the project root and that file. A Read that attached any sends `agents_md_nested` with `mode` and `file_count`.

4. **`agent.spawn` on `fork: true`.** The Agent tool starts a fork. Its prompt prefix is shared with the parent, so the nested files already delivered to the parent loop are copied to the fork's loop instead of being attached a second time.

5. **A resumed fork.** The run that resumes a fork is passed on untouched, and the fork keeps the set its own loop was given.

6. **A fork with no tool call behind it.** `/fork`, `/subtask` and `/btw`'s fork key produce an empty `tool_use_id`. Such a fork may hold an older transcript than its parent's, so its set of delivered files starts empty.